Three Claude prototypes at a greeting-card publisher live in the company's first-party Claude API organization, and its writers use a Claude Enterprise plan bought through AWS Marketplace. A developer subscribes to Claude Platform on AWS, the Claude API platform billed through AWS Marketplace, expecting the sign-up to attach to one of those two. It attaches to neither.

That result is by design. Signing up through the AWS Console always provisions a new Anthropic organization tied to the AWS account. It stands apart from every organization the company already has with Anthropic, and buying Claude Enterprise through AWS Marketplace makes no difference. In-place conversion doesn't exist: the first-party Claude API organization can't become a Claude Platform on AWS organization.

The publisher now has a third organization, and the developer should treat the move as a cutover to it, starting without the old API keys, workspaces or Claude Console settings.